Datadog provides out-of-the-box integrations for Anthropic and for the Claude Agent SDK. These integrations capture traces and performance telemetry automatically. According to the Claude Marketplace listing for Datadog Agent Observability, the result is that agents powered by Claude become easier to monitor and easier to optimize, since the data about their runs is collected by the integrations themselves.